Revvity Signals AI, a Claude marketplace listing that connects Claude.AI assistants to the Revvity Signals scientific intelligence platform, presents itself as doing more than search. In its own description, it can generate insights, summaries, reports, comparisons and recommendations. The listing says these outputs are grounded in trusted scientific data, provenance and workflow context.